**Thinking block preservation: same model or newer**

Preservation of thinking blocks across turns has a model condition on Claude Fable 5.1 and Claude Mythos 5.1, introduced with their launch on September 1, 2026. A thinking block that one of them produced is kept when you replay it, that is, send it back in a later request, only if the request goes to the producing model or to a newer one. Replay it to an earlier model and the API drops the block.